**Do the servers have to come down too when I move the dispatcher to a new proxy? And how do I know the new route works? (Self-hosted Claude Managed Agents, Kubernetes.)**

Leave the servers running. What you stop is the dispatcher, which manages sandboxes, along with those sandboxes. Follow the "Stop running work" procedure through step 3, which does exactly that. Stopping first matters because a running dispatcher can delete sessions' files when its proxy or `ANTHROPIC_BASE_URL` changes.

With the dispatcher down, set up the new proxy or address and read a session through it. A `200` response is your signal to proceed. Any other result means you hold off on applying dispatcher settings or restarting anything until that read succeeds.